**Scanning plugins when a pull request touches the marketplace**

To run a policy scan whenever a pull request changes files matching `.claude-plugin/**`, a repository can use a `pull_request` trigger with that path filter and an `ubuntu-latest` job. The job needs `contents: read`. It adds `id-token: write` only if it authenticates through Workload Identity Federation. Checkout uses `actions/checkout@v4` with `fetch-depth: 0` before the scan step:

```yaml
      - uses: actions/checkout@v4
        with:
          fetch-depth: 0
      - uses: anthropics/claude-plugins-community/.github/actions/scan-plugins@<PINNED-SHA>
```

This is the layout of `.github/workflows/scan-plugins.yml`, the sample that Anthropic's `scan-plugins` action documents.